**Q: My Claude Agent SDK agent uses one model for the main work and another for subagents. How can I see what each model used, subagents included?**

Use the per-model map on the result message: `modelUsage` in the TypeScript SDK, `model_usage` in the Python SDK. It maps each model name to token counts and cost, and it includes subagent usage.

```typescript
import { query } from "@anthropic-ai/claude-agent-sdk";

for await (const message of query({ prompt: "Summarize this project" })) {
  if (message.type !== "result") continue;
  for (const [modelName, usage] of Object.entries(message.modelUsage)) {
    console.log(modelName, usage.outputTokens, usage.costUSD);
  }
}
```

Like `total_cost_usd`, this map is a running total, so when a call emits several results you shouldn't add the maps together the way you add per-turn `usage.output_tokens`. The `costUSD` values are client-side estimates rather than billing data.